**Once the memo is done, what next steps does `/commercial-legal:review` offer?**

Four follow-ups close out this skill, which belongs to the Commercial Counsel plugin in Anthropic's claude-for-legal repository. Two are listed without conditions: a stakeholder summary for the business owner, and a redline .docx with tracked changes. The other two depend on circumstances. Creating a record in a CLM (contract lifecycle management) system is offered if one is connected, and adding the agreement to the renewal register is offered if the review found auto-renewal. The skill tells Claude to offer these after the review skills have run and escalations have been checked.